A Claude Enterprise admin who is tracking spend may want a plain-English answer to a cost question, or may want reporting on usage and cost. Anthropic's webinar "Scaling Claude with Cost Controls" points to a different tool for each need. Natural language answers about costs come from Analytics Chat, while reporting that covers both usage and cost is available through the Analytics API.